**Prompt review: asking Claude Cowork for a design doc**

A developer submitted this Claude Cowork prompt for comment:

```
Write a design doc about streaming.
```

**Comment 1: name the template.** Give Claude your RFC template and tell it to draft in that format. The output then follows your sections and headings, which is the structure reviewers expect to see.

**Comment 2: say what you will write yourself.** Once Claude knows which parts are yours, it handles the structure and the lookup, and your effort goes into the actual judgment call.

Both changes appear in this fuller version:

```
Write a design doc for moving our event pipeline from batch to streaming. Look up prior art and architecture constraints, then draft the proposal in our RFC template: problem, goals and non-goals, two or three approaches with trade-offs, the recommendation, and open questions. I'll fill in the parts only I know.
```

**Comment 3: ask for uncertainty to be marked.** Append "flag anything you're not confident about." You will know where to look first when reading the draft.

**Comment 4: supply a model to imitate.** An example you like, dropped into the working folder that Claude reads from, leads Claude to match its structure and voice.

**Comment 5: keep the result.** When the draft is right, ask Claude to turn the task into a skill of your own, or to edit the Engineering plugin's `/system-design` skill with your feedback. This takes a few minutes of conversation. A customized `/system-design` that holds your template, prior-art sources and reviewers' standing questions can be shared, so that teammates' RFCs arrive in the same shape.